**Q: Klaviyo email engagement dropped. Which skill in Klaviyo Skills – Automations.app helps find the cause, and what does it look at?**

Use `klaviyo-deliverability`. According to the listing for Klaviyo Skills – Automations.app in the Claude plugin marketplace, this skill diagnoses changes in Klaviyo email delivery and engagement. It draws on redacted reports, the status of the branded sending domain, and suppression and complaint signals. A separate skill in the same plugin, `klaviyo-account-audit`, also touches deliverability, but as one of several fix areas in an account audit, while `klaviyo-deliverability` is the one described for diagnosing a change.